**`Password or code not accepted` in Claude Desktop**

`Password or code not accepted` is a Claude Desktop message meaning that the remote machine refused your SSH login. `Sign in to <host> again`, where `<host>` stands for the machine's name, has the same meaning. In both cases the fix is to sign in again. Should the machine keep refusing, send its administrator your username, the output of `ssh -v`, and the fingerprint of any key that you sign in with.